On Windows machines running Claude Desktop on 3P, connecting people to a managed MCP server with no Connect press works differently depending on the identity provider. An organization on Entra ID uses the OS identity broker by giving `oauth.authFlow` the value `broker`. An organization on another provider needs that provider to accept the Windows sign-in. Both conditions attach to the boolean `oauth.autoConnect` in the server's `managedMcpServers` entry.